"Return sparse" is one of the rules that the `/claude-for-msft-365-install:bootstrap` command sets for a bootstrap handler, the HTTPS endpoint that sends per-user config to the Claude for Office add-in. It means the response should contain only the keys that differ from the manifest defaults. An empty object is a valid response:

```json
{}
```

Returning it means "this user gets the org-wide config."